**Design note: what MCP proposal SEP-1686 left for later**

SEP-1686 (created 2025-10-20) added a task primitive to the Model Context Protocol (MCP): a request tagged with a task ID, whose status and result the client retrieves afterward. The proposal records the experimental feature of the `2025-11-25` specification, and the current specification governs today. Three ideas appeared in it only as future work, outside the accepted design.

**Push notifications.** The design centered on client-driven polling. Server-initiated notifications about task state changes were deferred, with the remark that they matter most for operations lasting hours or longer, where continuous polling becomes impractical. A server could tell the client when a task completes or fails, when it reaches a milestone or significant state transition, and when it requires input, complementing the `input_required` status. Delivery might use webhook-style mechanisms or persistent notification channels, depending on what the transport can do.

**Intermediate results.** A task in this model returns results only upon completion. A later extension could stream analysis results as they become available, report finished phases of a multi-step operation, or supply preview data while processing continues. It would do so with multiple result notifications or response messages, all tied to one task ID.

**Nested tasks.** A task could spawn subtasks, each holding its own task ID associated with the parent. The server would track subtask completion and use the results to advance the parent, which would remain pending, potentially in a new `tool_required` status, until every required subtask completes.